An enzymologist plans to mutate one enzyme and take a single endpoint reading, and a reviewer has asked whether the design could reveal more. Two principles in the Intuition Pumps skill of Anthropic's bio-research plugin suggest where to look. "Systematic Over One-Off" says that high-throughput and systematic approaches often reveal more than single observations. One of the skill's examples fits her case: instead of mutating one enzyme, measure kinetic parameters across an entire enzyme family. "Dynamic Over Static" starts from the point that biological systems are dynamic and asks how process can be captured rather than a snapshot. She would reconsider her design twice, once for breadth across many cases and once for whether it follows change as it unfolds.